Kenji maintains a booking system for a chain of climbing gyms. He wants Claude to check open slots through functions he has already written, but at present he copies the schedule into each prompt by hand.

The subject he needs is tool use, and it has its own module, "Tool use with Claude", in the Claude Academy course "Claude with Google Cloud's Vertex AI". Following an introduction and a project overview, the lessons cover tool functions, tool schemas, handling message blocks and sending tool results. They go on to multi-turn conversations with tools, implementing multiple turns and using multiple tools. The last lessons treat the batch tool, tools for structured data, the text edit tool and the web search tool.

Kenji can follow the early lessons for his slot-checking function, then take "Using multiple tools" when he adds a second function. A quiz closes the module.